Anyone can type anything into the open chat box of a general-knowledge Q&A site, and its developer wonders about the worst case: a visitor using it to plan an attack. The site's Claude Platform workspace is encrypted with the developer's own key, and she assumes any record of the exchange could exist only under that key.

Customer-managed encryption keys (CMEK) have a limit here. Exigent risk of serious harm is one of three narrow grounds on which Anthropic may preserve specific records under Anthropic-managed encryption. Examples include CBRNE weapons development, offensive cyberattacks, and imminent threats of violence. The other grounds are a legal requirement to retain records and violations of Section D.4 of the Commercial Terms of Service or equivalent terms.

Outside of CSAM screening, preservation needs a human reviewer's explicit decision, and every instance produces a Compliance API Activity Feed event with a reason code.